A deployment agent for a trivia-night app ran a tool that dumped a config file, and the output included a database password. The developer asks whether that password leaves the server when the session gets its daily review.

It does. With risk detection on in self-hosted Claude Managed Agents, a check sends the content of each session it reviews to the organization's inference provider, where Claude Haiku 5.5 performs the review. That content includes any credential that appears in a tool result, so the password in the config dump goes along with the rest of the session history.

For future runs, the developer can look at credential vaults, a separate control that keeps credentials out of the agent's prompt and sandbox and that works together with risk detection.